To learn which sessions currently have a sandbox container on self-hosted Claude Managed Agents with Docker Compose (a development-only stack), ask Docker for their IDs. Expect one omission: any session queued for a free worker is missing, since no container exists for it so far. The IDs come from filtering `docker ps` to sandbox containers and printing a single label, `cma-server.session`:

```bash
docker ps --filter label=cma-server.sandbox --format '{{.Label "cma-server.session"}}'
```